**Reference: the tools of Word (By Anthropic), sorted by purpose**

The Claude plugin marketplace lists an extension called Word (By Anthropic), which gives Claude a way to work with Microsoft Word on macOS. Its listing names four kinds of work it enables, which are creation, editing, formatting and management of documents, and it names nine tools, the individual actions the extension exposes to Claude. The full list, in the listing's order, is:

```
create_document
open_document
get_document_text
insert_text
replace_text
format_text
save_document
close_document
export_pdf
```

The listing gives the tools as a flat list. Read by name, they can be matched against the four kinds of work.

**Creation:** `create_document`.

**Editing:** `insert_text` and `replace_text`, with `get_document_text` as the tool that reads a document's contents.

**Formatting:** `format_text`, the only tool whose name refers to formatting.

**Management:** `open_document`, `save_document`, `close_document` and `export_pdf`. The last of these is the only tool whose name mentions a file format, PDF.

Four of the nine names end in `_document` and four end in `_text`, which leaves `export_pdf` as the single exception to that pattern.

One point about ownership goes with the tool list. These tools act on a Microsoft product, but Word (By Anthropic) has no affiliation with Microsoft Corporation, and Microsoft Corporation does not endorse it.